A developer who finds that thread-based code has no support on Claude Models on Google Cloud (Google managed) might suspect a conflict with resumption and try disabling it. That experiment changes nothing. The reverse attempt, enabling Resumable Messages (beta) in the hope of unlocking the capability, is equally fruitless. The limit belongs to the platform and is independent of the resumption setting: message threads are not available on the Google managed offering with Resumable Messages, and they are not available without it.